**Q: My demo script makes a single API call with the text editor tool and then prints the fix for a syntax error in `primes.py`. Except there's no fix in the response. How many steps does this really take?**

It takes more than one call. With `claude-opus-5-6`, the `text_editor_20250728` tool and the prompt "There's a syntax error in my primes.py file. Can you help me fix it?", the first Messages API response ends with `"stop_reason": "tool_use"`. It contains a `tool_use` block whose `input` asks to read the file:

```json
{"command": "view", "path": "primes.py"}
```

The tool runs in your environment, so your script has to read `primes.py` and send the contents back in a `user` message with a `tool_result` block. After seeing the file, `claude-opus-5-6` identifies the missing colon on the `for` line and proposes a `str_replace` edit, which your script also performs.